A college student on a tight budget hears classmates talk about a gallery of homemade apps inside Claude. He doesn't pay for a subscription, can't tell whether he is allowed in, and doesn't know where to click.

What his classmates mean is the artifacts space, a dedicated area for artifacts, which are the apps, tools and games users create by describing ideas to Claude. It is opened from the sidebar in the Claude app. Anthropic's June 25, 2025 announcement listed it as available to Free, Pro, Max and Ultra users, so a student on the Free plan was included. From the sidebar he can enter the space to browse for inspiration, customize existing creations, or build something entirely new.